Dashboards with gauges and range selection can be built in Blazor from DevExpress visualization components. Examples of such components are `DxBarGauge`, `DxRangeSelector`, `DxSankey`, `DxSparkline` and `DxMap`. For generating and configuring them, the DevExpress Blazor Components plugin, listed in the Claude marketplace, includes a skill under the name `devexpress-blazor-gauges`.